A software consultancy moved offices last month, and its latest Claude invoice still carries the old street address. The administrator starts drafting a message asking Anthropic to send a corrected copy.

That request can't be fulfilled. For a Claude Team plan purchased directly on the web, an invoice that has been issued can't be edited, corrected or reissued. The name and address on it reflect the organization's payment method at the moment of issue, and they stay that way.

The administrator can still fix what comes next. An owner of the organization updates the billing details in Organization settings > Billing, and the new address appears on the next invoice and those after it. Because changes apply to future invoices only, the owner should make the update before the next renewal or any mid-cycle seat change, which is invoiced immediately.